**Design note: where Claude Code and Claude Desktop usage is billed on Google Cloud**

**Context.** Our company buys Claude through Google Cloud. Claude Code and Claude Desktop therefore reach Claude by way of our own Google Cloud project. Staff authenticate with Google Cloud credentials, and nobody needs an Anthropic API key for this path.

**Which service.** Google Cloud sells Claude as two services. In the console, the Google managed one appears as Claude models in Model Garden, where each model has its own card, and the other is the option labeled Anthropic managed. We work with the Model Garden cards, so this note covers Claude Models on Google Cloud (Google managed).

**Billing.** Google Cloud bills this service as Agent Platform usage. Agent Platform, formerly Vertex AI, is the part of Google Cloud in which Google operates the Claude models. Whatever people send from Claude Code or Claude Desktop counts as that same usage.

**Models to enable.** Without a pinned model, Claude Code on Agent Platform uses two models: `claude-opus-5-5` as the primary, and its default Claude Sonnet model for background tasks. We enable both in Model Garden. Claude Opus models have a higher per-token price than Sonnet models, and leaving the primary model unpinned means being billed at the Opus rate.

**Out of scope.** Any tool that calls `api.anthropic.com` with an API key is using neither the Google managed nor the Anthropic managed service on Google Cloud, and this note does not describe it.